**Q: I got a 503 while adding a credential through the Claude Tag API. I assume that retrying is risky because I could end up with two copies, so should I avoid it?**

Retrying is the right move if `error.details.error_code` is `create_outcome_unknown`. In the Claude Tag API, a beta for Claude Enterprise organizations only, that code comes with status `503` and means the API couldn't confirm that it added the credential to the Bundle. The message reads:

```text
the credential may or may not have been stored; send the request again, which adds no duplicate
```

Resend the same request. You might then see `credential_already_exists` (status `409`). After a resend, the existing credential is usually the one that your first request added, and nothing more is needed.